Marta's team writes everything in Python, and she worries that Claude will work worse with their integration unless they switch to TypeScript, which she has heard is the usual choice. The `build-mcp-server` skill in the mcp-server-dev plugin does list the official TypeScript SDK (`@modelcontextprotocol/sdk`) as the default framework for Model Context Protocol (MCP) servers. It also tells Claude that if the user already has a language or stack in mind, it should go with it. The reason is that the two recommended frameworks, the TypeScript SDK and FastMCP 3.x (`fastmcp` on PyPI) for Python, produce identical wire protocol. Marta's team can stay in Python and build on FastMCP without changing what travels between server and client.